To submit Claude requests for asynchronous processing from Python, build each one from two SDK types. The Messages parameters go in `MessageCreateParamsNonStreaming`, found in `anthropic.types.message_create_params`, and the wrapper that adds the identifier is `Request`, found in `anthropic.types.messages.batch_create_params`.

```python
import anthropic
from anthropic.types.message_create_params import MessageCreateParamsNonStreaming
from anthropic.types.messages.batch_create_params import Request

request = Request(
    custom_id="my-first-request",
    params=MessageCreateParamsNonStreaming(
        model="claude-opus-5-6",
        max_tokens=1024,
        messages=[{"role": "user", "content": "Hello, world"}],
    ),
)

client = anthropic.Anthropic()
message_batch = client.messages.batches.create(requests=[request])
```

The last line calls the Message Batches API through `client.messages.batches.create`.